An Owner has added a custom connector for an MCP server that Claude reaches over an MCP tunnel in Claude Enterprise, and you want evidence that the OAuth values are right. You connect it from claude.ai, sign in, and grant approval when access is requested. A working configuration ends with claude.ai showing that connector as connected. If the connector doesn't reach that state after those steps, the sign-in check hasn't passed.